A harness that wants cheaper routine turns and deeper hard turns has to consider what the switch does to cached input on the Claude API. Altering the request-wide level between calls should be counted as a cache restart. Altering it for an individual message preserves the cache, on two conditions: the model accepts it and the `thinking` setting being sent accepts it. If either refuses, the response is a 400. Merely stating the model's default level is harmless, being equivalent to leaving it out. The parameter in all three cases is `effort`.